A contractor has one afternoon to adapt the road trip planner quickstart from anthropics/claude-quickstarts and wants to know what to read before touching anything. The project's CLAUDE.md names three files. `src/lib/use-managed-agent-session.ts` is the client runtime: it holds one EventSource (the browser's connection to the event stream), the SDK accumulator, and the habit of re-syncing on connect. `agents/setup.sh` is where each vault credential's `injection_location` is set, which decides where in a request a vendor key is placed. `agents/roadtrip-planner.md` contains the planner prompt and the `multiagent` roster, and that roster names the reviewer file `agents/plan-reviewer.md` by path. Together they cover streaming in the browser, credential placement, and the pairing of the two Claude Managed Agents.